**Making the very first answer quick**

A sales engineer, Kofi, is in a Slack channel thread about a customer demo that starts shortly. Claude hasn't joined the thread yet, and he wants even its first answer to arrive quickly.

Claude Tag, which is Claude working in Slack, lets him send this in the thread before asking anything:

```text
@Claude !fast
```

The command turns on fast mode, which gives faster output at a higher cost per token. Sent in a thread, it changes that thread's session, the conversation Claude runs there. In a channel thread Claude isn't part of yet, it starts the session in fast mode and switches a non-Opus model to the newest Opus model Kofi can use. His next request then runs fast from the start, provided that Opus version supports fast mode.

Direct messages differ: there `!fast` works only inside a thread where Claude is already working.